**Q:** We're on Claude Enterprise and I keep seeing `experimental-claude-tag-2026-10-21` in a colleague's integration. Is that a model name? Should I swap it for something newer?

**A:** It isn't a model. `experimental-claude-tag-2026-10-21` is the beta header value for the Claude Tag API, which is still in beta. Your colleague's code sends it because it calls that API, for example to manage the credentials stored in a Claude Tag Bundle, so leave the string exactly as it is. Access has one more condition: the Claude Tag API is offered to Claude Enterprise organizations only. Your organization qualifies, but the same integration isn't available to an organization outside Claude Enterprise.